To keep long sessions tidy, a language-tutoring chat app rewrites old messages before resending the conversation. It also switches mid-chat to an older model at busy times, and the team copies saved chats into an unrelated account for testing. They now plan to adopt Claude Sonnet 5.6.

All three habits touch thinking blocks, the parts of a response that carry the model's reasoning and get replayed in later turns. On Claude Sonnet 5.6 and Claude Opus 5.6, the history-editing check, which concerns edits to earlier turns, is enforced for every account. The app should resend earlier turns unchanged.

Thinking blocks from these two models also don't carry to earlier models, so the busy-hour switch can't reuse them. Finally, the blocks work only in the account that produced them or in one linked to it. Replaying saved chats with their thinking needs the original account or a linked one.